Every action in a video editor's chat assistant is a tool: trim, crop, fade, caption, export and so on, 24 in total. Tired of patching malformed arguments, the developer wants Claude Sonnet 5 held to the schema on all of them.

Strict tool use, part of structured outputs on the Claude API, is the feature for this, and setting `strict: true` on a tool turns it on. On Claude 5.5 and earlier models, which include Claude Sonnet 5, a single request can carry at most 20 tools with `strict: true`. All 24 would be four too many.

Non-strict tools aren't counted toward the 20, so nothing has to leave the assistant. The developer marks the 20 tools whose arguments matter most as strict and sends the remaining four in the same request without the flag.